An engineer maintains a Markdown knowledge base app in which Claude rewrites help articles. His older integration handled a command from Claude that reversed an edit. Preparing a move to Claude 4, he wonders whether that handler still has a job.

The relevant release is `text_editor_20250429`, the version of the Claude API text editor tool released April 29, 2025 for Claude 4. It removed the `undo_edit` command and kept all other capabilities, so `view`, `create`, `str_replace` and `insert` remain. It also updated the tool's name to reflect its `str_replace`-based architecture. The later `text_editor_20250728` differs only by fixes and an optional `max_characters` parameter, so it lacks `undo_edit` too, and is provided under the name `str_replace_based_edit_tool`.

His `undo_edit` handler has no matching command in these versions. To keep articles recoverable, his app can copy each file as a backup before Claude edits it.